# Self-check: keys and replies in Claude Code agent view

These questions cover agent view, the research-preview screen for Claude Code background sessions that `claude agents` opens. A peek reply is a message that you send to a session while checking on it from that screen.

**You cleared a long task description from agent view's input by mistake. What brings it back?**
Press `Ctrl+Y`. Claude Code v2.1.323 made that key restore cleared text in the input.

**Which key finds a session by name, and which keys move between group headers?**
`Ctrl+F` finds sessions by name, and `Alt+↑` / `Alt+↓` jump between headers. Both shortcuts arrived in v2.1.288.

**Can those shortcuts be assigned to other keys?**
Yes. Version 2.1.288 made them rebindable, together with `Ctrl+R`.

**A session is in the middle of a turn and you send it a command as a peek reply. When does the command run?**
Under the rule that v2.1.287 set, it runs once the current turn finishes. That held even for commands that execute the moment you type them at a session's own prompt.

**What are the exceptions to that wait?**
A reply of exactly `/stop` halts the session at once, also from v2.1.287. Version 2.1.290 added four more: `/model`, `/effort`, `/rename`, and `/usage` run immediately when sent to a working session.

**On v2.1.288, does `/rename` sent as a peek reply take effect mid-turn?**
No. That version falls after v2.1.287 and before v2.1.290, so the command waits until the turn ends.